A European deployment that wants Messages API calls to Claude in Amazon Bedrock routed directly to one region, without an inference profile, can pick Ireland (`eu-west-1`) or Stockholm (`eu-north-1`). The label for that capability is "In-region only", and no other `eu-` region has it. Paris, London, Spain, Milan, Zurich, and Frankfurt offer the Global and EU endpoint types, both of which Ireland and Stockholm list as well.